**Default exclusions in contact-actions filter runs**

For runs built on a filter, the Common Room contact-actions skill has Claude add four exclusions unless the seller says otherwise, and list the ones it added. They are customers (for net-new outreach), teammates, unreachable contacts who lack the email a sequence needs or the phone a call list needs, and contacts sent to a sequence in the last 30 days, where the workspace exposes that as a filter. When an exclusion can't be expressed as a filter in the workspace, Claude is to say so instead of skipping it silently.